A travel-guide publisher's admin panel pushes revised agent settings into live sessions. For sessions busy fact-checking hundreds of hotel listings the push fails, so the developer added an interrupt beforehand. It still fails.

In Claude Managed Agents (beta), changing a session's `agent` through `sessions.update()` returns 400 with `workflow_run_open` for as long as any dynamic workflow run is open. A run is the agent's batch of threads for many-piece work, and a paused one counts as open. A `user.interrupt` stops the agent's turn but ends no run, which is why the workaround changes nothing.

Two routes clear the block. Send a `user.message` asking the agent to stop its runs, or wait until every run has sent `workflow_run.status_ended`, then retry the update. Waiting carries a risk, since a paused run might not end by itself.